# Planning Note: Making the Prospect Gap Visible to Stakeholders with the Claude App

**The problem.** A gift pyramid, the tiered breakdown of a campaign goal from the lead gift down, is usually built in a spreadsheet shortly before a feasibility study. Such a sheet shows gift counts well and tends to bury the prospects behind them. Three $100K gifts call for nine to twelve qualified prospects at that level. Most mid-size organizations hold four or five. Feasibility turns on that shortfall, and it stays out of sight until someone forces it into view.

**The approach.** Have Claude draw the pyramid inline in the Claude app and include the instruction "flag where I'm thin". Without it, Claude states what each tier requires. With it, Claude carries out the comparison and calls out the prospect gap. In one $2M example, the response had summary cards reading 94 total gifts needed, 288 qualified prospects and 2 thin tiers, above a seven-tier table. The top four tiers carried a Thin or Watch status, and notes explained why the $200K and $140K tiers were marked Thin.

**The presentation.** For a live feasibility conversation, ask Claude to turn the pyramid into an artifact, a version you can bring into the meeting. Drag the goal in front of stakeholders and let them watch the prospect requirements shift at each amount, including the number someone floated in a board meeting.

**A caution for the room.** The ratios behind the flags are sector rules of thumb. A Thin label marks a tier to examine, and the pyramid as a whole is a stress test rather than a launch decision.